Priya builds internal tooling for a design studio. Her team often sends screenshots and documents along with their prompts in Claude Code, Anthropic's agentic coding tool. She maintains a hook for the moment a prompt is submitted, and she wants it to know what came with the text and where each picture is.

Claude Code 2.1.348 added a field for this. The input of `UserPromptSubmit` hooks gained `attachments`, which lists the images and documents that were sent with the prompt. Each image comes with a file path.

Priya's hook can read `attachments` from its input on version 2.1.348 and use the path of every screenshot. The changelog mentions a file path only for images, while documents are described as included in the list.